**Models that `CLAUDE_CODE_AUTO_MODE_MODEL` doesn't accept**

`CLAUDE_CODE_AUTO_MODE_MODEL` selects the classifier, the model that reviews actions in Claude Code auto mode, on v2.1.302 or later. Claude Code doesn't accept Claude Opus 5 or later, or Sonnet 5.5 or later, in that role. If the variable holds one of them, the default classifier model checks your actions instead. The fix is to set another model, for example `claude-sonnet-4-6` for Claude Sonnet 4.6.